A used-bookstore inventory tool describes its JSON layout in one dictionary and reuses it for streaming, token counting and bulk jobs. On the `anthropic` Python SDK 1.x, the developer notices that some methods still list `output_format` and assumes those calls are fine.

They are not, because the dict form fails in two different ways. On `beta.messages.create()`, `beta.messages.count_tokens()` and batch params, the `output_format` parameter is gone. On `messages.stream()`, `beta.messages.stream()` and `messages.count_tokens()`, the parameter remains, for Pydantic models or classes, but a dict now raises `TypeError` although 0.x accepted one.

One edit handles both cases:

```python
with client.messages.stream(
    ...,
    output_config={"format": {"type": "json_schema", "schema": book_schema}},
) as stream:
    message = stream.get_final_message()
```

Where a call already passes `output_config`, add the `format` key to it.